**Q: First pass achieved in my Claude tier × effort cost search. What changes now?**

Three things change. First, the cell that cleared your quality floor (call it tier k at effort e) becomes the incumbent, and you record its cost as c*. Second, you drop the remaining cells in that tier's row, meaning the same model at higher effort. Third, you step down to the next lower model tier.

From this point the search has a price ceiling: you only run cells whose projected cost is under c*. If the pass margin over the floor is inside your eval's noise bar (its run-to-run variation), give the cell a second run before you set c*.